**Q: Since Bedrock agents can only be archived in the Go SDK, I'm guessing memory stores can't be deleted either? I'd like to list mine and remove the leftovers from testing.**

Memory stores can be deleted. In the Anthropic Go SDK, the beta method `client.Beta.Bedrock.MemoryStores.Delete` sends DELETE /v1/memory_stores/{memory_store_id} and returns `*anthropic.BetaManagedAgentsDeletedMemoryStore`. It takes a context, the memory store ID and a body value.

To see your stores first, call `client.Beta.Bedrock.MemoryStores.List`, which sends GET /v1/memory_stores and returns `*pagination.PageCursor[anthropic.BetaManagedAgentsBedrockMemoryStoreListItem]`. Both methods also return an `error`.

```go
// listParams is an anthropic.BetaBedrockMemoryStoreListParams
page, err := client.Beta.Bedrock.MemoryStores.List(ctx, listParams)

// body is an anthropic.BetaBedrockMemoryStoreDeleteParams
deleted, err := client.Beta.Bedrock.MemoryStores.Delete(ctx, memoryStoreID, body)
```